**Starting a whole team on the same model**

Renee supervises a records-processing unit. Her onboarding sheet tells every new clerk which model to select in Claude Desktop, and people still forget, so she asks the agency's admin whether the choice can be made for them.

In Claude for Government, this belongs to the seat tier that the clerks are assigned. Release 2026.10.14.1 added a **Default model** setting to seat tiers, together with an **Always start with the default model** option. That option needs Claude Desktop 2.110.0 or later.

The admin sets **Default model** on the clerks' seat tier and turns on **Always start with the default model**, after confirming that the unit's computers run at least version 2.110.0. Both settings appear in the Compliance API's seat tier create and update activities, so the admin's change shows up there.